Workspace-level ZDR is how zero data retention (ZDR) for end customers (a company's own customers) works on three platforms: Claude Platform, Claude Platform on AWS and Claude Models on Google Cloud (Anthropic managed). The other platforms use larger units. Amazon Bedrock applies ZDR to a whole AWS account. On Claude Models on Google Cloud (Google managed) it can cover a whole Google Cloud project, and on Microsoft Foundry it can cover a whole subscription.